`client.beta.sessions.retrieve` in the Python SDK returns a Claude Managed Agents (beta) session, and its `outcome_evaluations` attribute can be looped over to see outcome status. An outcome is a goal that a grader scores against a rubric. Each entry has an `outcome_id` and a `result`:

```python
session = client.beta.sessions.retrieve(session.id)
for ev in session.outcome_evaluations:
    print(f"{ev.outcome_id}: {ev.result}")
```

The printed lines look like `outc_01a...: satisfied`.